**Estimating a ticket: what do we still have to build around Anthropic's Linked billing refresh sample?**

Budget for four pieces with the full refresh sample for Claude Platform OAuth (beta):

1. A lock that all your replicas share, since the sample's own lock doesn't reach other replicas.
2. The wait and resend after a `429` or a `503` refusal (one with a `retry-after` header and top-level `"type": "error"`). The sample reports these as errors.
3. A pause of your other customers' refreshes, on every replica, after a lost refresh.
4. Read and write functions for your secret store: `load_tokens()` and `save_tokens()` in Python, `loadTokens()` and `saveTokens()` in TypeScript, Go, Java and PHP, and `LoadTokens()` and `SaveTokens()` in C#.